A connector that can't be added, or that shows no tools, means a request through the Claude Enterprise MCP tunnel is stopping somewhere along its path. Walk the path in sequence. Start by confirming that the tunnel stack has a connection. Next, see that the tunnel appears under **Tunnels** in the same organization as the connector, and then that it holds a certificate. Fourth, compare the URL's subdomain with the routes of every install. The last check is the MCP server's path at the end of the connector URL, for example `/mcp`.